A legal research agent on the Claude API keeps running out of context on long matters. Its developer recently turned on a feature that lowered the bill for repeated tool definitions and expected the space problem to ease too. It didn't.

That feature, prompt caching, changes cost and leaves size alone. On Claude Platform, prompt caching reduces what you pay for tokens on subsequent requests, but the number of tokens in the context window stays the same. Cached tool definitions occupy as much room as uncached ones.

To free space, the developer needs a different approach. Tool search keeps tool definitions out of context until Claude asks for them. Context editing removes old `tool_result` blocks (stored tool outputs) from history. Programmatic tool calling keeps intermediate results out of history altogether. All three can run alongside prompt caching.